A revocation request (`POST https://auth.claude.com/v1/oauth/revoke`) that carries a `connection_id` ends exactly that connection, the record tying a customer's Claude organization to a user profile. In Linked billing (Claude Platform OAuth, beta), this is the back-end route to choose for a single connection. The Claude API's `POST /v1/user_profiles/{id}/unlink` can't be narrowed that way: it ends every connection of your app on the profile, matching a revocation that sends `user_profile_id`.